**My understanding is that Cyera reports a destructive agent action after it has happened, so we can clean up. Correct?**

That isn't how Cyera describes it. Its Claude Marketplace listing, under "Stop Agents from Executing Destructive Actions," says the interception takes place at execution, before the action can cause harm. Three kinds of action are named: out-of-policy commands, unapproved database modifications and unauthorized external transfers. If an agent attempted a database change that had not been approved, for example, Cyera's claim is that the change would be intercepted as the agent tried to execute it.